In Anthropic's Small Business plugin, the lead-triage skill has Claude filter the lead list strictly on the `lifecyclestage` field, keeping Lead or MQL only. The stated reason is that calling a `Customer` or `Evangelist` as a lead prospect is embarrassing. Contacts with no stage recorded stay on the list with a warning flag:

```
Filter strictly: lifecyclestage = Lead or MQL only.
If a contact has a blank lifecycle stage, include with a warning flag:
"⚠ Lifecycle stage not set — confirm this is a lead before calling."
```